**Question:** Would a plain `kubectl logs` on one pod be enough evidence from our compromised MCP tunnel? We're on Claude Enterprise with a Helm install.

**Answer:** Use the loop below, which selects pods by the install's instance label and captures both current and previous container logs:

```bash
for p in false true; do
  (umask 077; kubectl logs -n mcp-tunnel -l app.kubernetes.io/instance=mcp-tunnel --previous=$p \
    --all-containers --prefix --timestamps --tail=-1 --ignore-errors --request-timeout=20s >> ~/tunnel-logs.txt)
done
```

`umask 077` gives the file restrictive permissions, since it can hold sensitive data. Replace `mcp-tunnel` with your install name if it differs, use another file name for each further install, spend no more than 1 minute, and copy the file to a safe system without delaying the shutdown.